Four Python jobs feed a real-estate listing writer, and each one builds a different Anthropic client. Before bumping the `anthropic` package to 2.0.0, the first version on API version `2026-10-21`, the developer wants to know which jobs will start presenting their key in a new header.

The answer depends on the client class:

- `Anthropic` and `AsyncAnthropic` change. The `api_key` argument and the `ANTHROPIC_API_KEY` environment variable now go out as `Authorization: Bearer <key>`, the header `auth_token` already uses.
- `AnthropicAWS` changes the same way, for `api_key` and `ANTHROPIC_AWS_API_KEY`.
- `AnthropicFoundry` does not change and still sends its key as `x-api-key`.
- `AnthropicBedrockMantle` does not change either, because it already sent a bearer token.

For jobs in the first two groups, review any proxy, middleware, log filter or test stub that reads `X-Api-Key`. Checks written for the Foundry job can go on expecting `x-api-key`.